Mid-conversation `role: "system"` messages, tool-change messages, turn-scoped `clear_at` reminders that are never deleted, server-side context editing and summary-only compaction all stand in for history edits on the Claude API. They keep the transcript append-only, which avoids the 400 `Invalid signature in thinking block`. That error follows edited history replayed with thinking blocks on Claude Fable 5.2, Mythos 5.2, Opus 5.6 and Sonnet 5.6 on every account, and on Claude Fable 5.1, Mythos 5.1, Opus 5.5, Sonnet 5.5 and Haiku 5.5 under preserved thinking.